Dave Breslin, Executive Vice President at GC Wealth, spoke about Nevis, the Claude-powered wealth management platform, in Anthropic's case study on the company. "We expect Nevis to eliminate thousands of hours of manual work across the firm," he said. "That will free up advisors to spend more time with clients and less time on routine operational tasks."